# Why `idle` is not always enough to end a Claude Managed Agents session

Two operations end a session in Claude Managed Agents, which is in beta. Archiving closes the session to new events and leaves its history in place. Deleting erases the record, the events and the associated sandbox for good, so it suits only sessions whose history nobody needs.

Both operations share a first precondition, which is the session's status. While the status is `running`, the agent is actively executing and neither call is allowed. The remedy is a `user.interrupt` event sent alone, followed by a wait until the status reads `idle`.

A second condition is easier to miss. A session can report `idle` while one of its workflow runs is still open, and an interrupt does not end a run. With a run open, the result of either call cannot be predicted:

| Call | One possible result | The other possible result |
| --- | --- | --- |
| Archive | 400 error | Succeeds and ends the run |
| Delete | 400 error | Succeeds, and no `workflow_run` event reports that the runs ended |

The successful outcomes carry their own costs. An archive that goes through cuts off a run that may have had work left. A delete that goes through leaves any code that waits for a closing `workflow_run` event waiting for something that never arrives.

Predictable behavior comes from closing the runs first. Send a `user.message` asking the agent to stop its runs, or let each run finish. Once the runs have ended and the session is `idle`, archive or delete it.